A climbing gym's training-plan page tried `echo $event->content` to show what its agent said, and members got no readable advice. The property isn't a string. In Claude Managed Agents, an `agent.message` event holds an array of content blocks, each with its own `type`. PHP code using the SDK's beta namespace walks `$event->content`, picks the blocks where `$block->type === 'text'`, and prints `$block->text` for those. Blocks of any other type are passed over, and so are events that this page doesn't display.

```php
// $stream comes from $client->beta->sessions->events->streamStream()
foreach ($stream as $event) {
    match ($event->type) {
        'agent.message' => array_walk(
            $event->content,
            static fn($block) => $block->type === 'text' ? print($block->text) : null,
        ),
        default => null,
    };
    if ($event->type === 'session.status_idle' && $event->stopReason->type !== 'requires_action') {
        break;
    }
}
$stream->close();
```